# Worked example: a first variance commentary with Claude

An analyst wants to test Claude on a task that uses her real sources and is simple to verify. She picks March, a month already closed, for which she knows why each variance happened. Her Variance review project in Claude, a shared set of files and instructions that its chats use, holds the commentary template, the account mapping, February's approved commentary as a format example, and the March budget-vs-actuals export with transaction detail. March's approved commentary stays out of the project during the test.

She opens a new chat inside the project and sends a request in three parts: audience and form, sources, and gaps.

```
Draft the March variance commentary for Commercial operations, cost center 410. Our controller reviews it before Thursday's staff meeting. Make it a doc I can share with the controller to edit.

Build it from the budget-vs-actuals export in this project, in the order of our commentary template. Explain every variance over 10% or $10,000, and cite the export row for each figure.

Where the data doesn't explain a variance, or the budget owner still has to confirm something, mark it "To confirm" instead of filling it in. List the assumptions you made at the end.
```

Before sharing anything, she evaluates the draft in a fixed order. The total comes first, compared with the export before she reads a single explanation; had they differed, she would have asked Claude which rows it summed. Next she checks every figure against its cited row. Last, she holds each explanation up against the reason she already knows. One explanation doesn't match, so she says so in the same chat and asks Claude to correct it. Sign-off belongs to her and the controller.